A filler on the bottling line failed overnight and is still stopped when the production manager opens the morning report. Her downtime log is sorted by minutes lost, and she is afraid the unfinished outage will sink to the bottom. The `breakdown-to-next-report` skill in the Claude for Manufacturing plugin has a rule for this. In its downtime record, `duration_minutes` is null while the machine is still down and is never zero, because a zero would rank an ongoing outage last in a log sorted by minutes. When the report runs with the machine still down, three things happen: the record carries the null duration, it leads the report's exceptions, and it is excluded from the minutes ranking with that exclusion stated. The filler therefore appears first among her exceptions, and the report says it was left out of the ranking.